PHP code that refers to the content type of a Claude API message needs new names after moving the SDK to API version `2026-10-21`. This covers class references as well as PHPStan type names, such as the shape type once known as `ContentShape`. Where the code says `MessageParam\Content`, write `MessageContentParam`, and where beta code says `BetaMessageParam\Content`, write `BetaMessageContentParam`.

```text
MessageParam\Content      -> MessageContentParam
BetaMessageParam\Content  -> BetaMessageContentParam
ContentShape              -> MessageContentParamShape
```